Developers who want an AI agent to work on a task through continuous loops can use a methodology that Geoffrey Huntley pioneered, known as the Ralph Wiggum technique. In it, an agent is given a prompt repeatedly and improves its work iteratively until completion. Anthropic's anthropics/claude-plugins-official repository on GitHub holds a Claude Code implementation of this method at plugins/ralph-loop, and the plugin's name is Ralph Loop.